Claude-issued auth (beta), an identity source for connectors under Enterprise-managed auth on Claude's Team and Enterprise plans, requires neither an identity provider nor single sign-on (SSO). Anthropic still recommends enforcing SSO for the Claude organization. When Claude signs a member in to a connector this way, it checks organization membership only. It does not check SSO, multi-factor authentication (MFA), or the connector's own sign-in rules.